`expansion-update`, a skill in the employment-legal plugin of Anthropic's claude-for-legal repository, works on an existing expansion tracker, the file recording a country's international expansion items. When that file does not exist for the requested country, the skill instructs Claude to respond: "No expansion tracker found for [country]. Run `/employment-legal:expansion-kickoff [country]` to start one." The user is thus pointed to the kickoff command to begin a tracker.